**One identifier carries a group member into other Compliance API queries**

After listing a group's members in the Claude Compliance API, a script often needs each person's activity, chats or remote sessions. The Activity Feed, the chat list and the remote session list all accept `user_...` identifiers, and every member record already contains one, next to `email`, `created_at` and `updated_at`. A full name takes one more step, a lookup in the organization users list. The member field that holds the reusable identifier is `user_id`.